On Friday night an agent that manages a manufacturer's production orders began acting strangely, and the plant's IT manager heard about it on Monday morning. For the review, she needs to know what to measure and what goal to set.

Anthropic's Zero Trust for AI Agents guide calls the metric detection speed: how quickly a team becomes aware that an agent is behaving unexpectedly. It is measured from anomaly occurrence to human awareness, so her clock starts on Friday night and stops only when a person knew on Monday.

For critical systems, the guide sets a target of detection within an hour. Its reasoning is that the difference between minutes and days translates directly to damage contained. If the plant counts this agent as a critical system, a gap lasting a weekend misses the target widely.